User profile attribution, the linking of a Claude API request to an end customer's `uprof_` ID, needs its own verification step. The response doesn't echo the ID, so a successful call is no evidence that it arrived. A code path you overlooked may never set it, and a proxy or gateway may strip the header. Logging the ID lets you count end-customer requests sent without one, though your logs record only what left your system and not what arrived.